**`session.thread_status_idle`**

`session.thread_status_idle` is the Claude Managed Agents (beta) event emitted when a session thread's turn completes and the thread goes idle. A session thread is one thread in a multiagent session, and each has its own event stream. A read loop on such a stream exits when this event arrives, as in this Python SDK fragment where `stream` is an open thread stream.

```python
for event in stream:
    match event.type:
        case "session.thread_status_idle":
            break
```